**Why Remote Control or `/schedule` may be off despite a Claude.ai login**

A Claude Code user signed in to Claude.ai could still find Remote Control, `/schedule`, notification preferences and claude.ai MCP connectors unavailable. That behavior came with version 2.1.139 on May 11, 2026, which turned all four off whenever API credentials were configured, even alongside the login. The triggers were `ANTHROPIC_AUTH_TOKEN`, `apiKeyHelper` and `ANTHROPIC_API_KEY`, and the fix was unsetting the API key.